**Why is a retired model missing from the Claude API model list?**

*I assumed listing models with no filters would show everything, old ones included. I can't find a model that I know has been retired.*

An unfiltered call to the beta List Models endpoint (`GET /v1/models`) does not show everything. With no lifecycle filter, it returns models in the `active` and `deprecated` stages. Models in the `retired` stage are included only if you ask for `retired` by name.

The filter is the optional `lifecycle[]` query parameter. It takes up to 3 values from `active`, `deprecated` and `retired`, and a model is listed if it is in any of the stages you supply. This request fetches the retired models:

```bash
curl -g "https://api.anthropic.com/v1/models?lifecycle[]=retired" \
    -H 'anthropic-version: 2026-10-21' \
    -H "Authorization: Bearer $ANTHROPIC_API_KEY"
```